To build a tracing view for an insurance-quote summarizer, a developer pairs each review's beginning and end by nearest timestamp, and estimates token counts from text length.

Claude Managed Agents (beta, header `managed-agents-2026-04-01`) supplies both directly. When an evaluation cycle ends for an outcome (a target result that a grader scores against a rubric), the `span.outcome_evaluation_end` event names its start event in `outcome_evaluation_start_id` and its outcome in `outcome_id`. A `usage` object reports the tokens. The relevant fields look like this:

```json
{
  "outcome_evaluation_start_id": "sevt_01def...",
  "outcome_id": "outc_01a...",
  "usage": {
    "input_tokens": 2400,
    "output_tokens": 350,
    "cache_creation_input_tokens": 0,
    "cache_read_input_tokens": 1800
  }
}
```

The join needs one exception. If the session was interrupted before any `outcome_evaluation_start` fired, `outcome_evaluation_start_id` is an empty string, so the trace has no start event to match.